**Q: Is there a way for an agent running in Claude Managed Agents to log in to our MCP server as itself? And which side builds that?**

Yes. The feature is called workload authorization grants, and it is in beta and available by request. It lets an agent in Claude Managed Agents obtain an access token for your MCP server under its own identity.

Anthropic sends a grant, a short-lived JWT that identifies the agent and its organization, to your token endpoint. The team that runs the MCP server builds the receiving side: you configure your OAuth authorization server to verify that grant and, when it passes, to reply with an access token. Your MCP server then validates that access token like any other.